An account executive named Tomás has a sales call next week, and the prospect is also talking to two rival vendors. He knows little about the prospect's business and hasn't followed what the rivals have done lately.

LMTY Skills, a plugin in the Claude marketplace for company and market research, covers this situation. Its listing names four uses: "research any company, track how your market and competitors are moving, prepare for competitive deals, and see what people say about you in public."

Each use lines up with a gap in Tomás's preparation. Researching any company applies to the prospect. Tracking the market and competitors applies to the two rivals. Preparing for competitive deals is the call itself. The fourth use, seeing what people say about you in public, concerns the reputation he brings into the conversation. These four uses are the listing's own description of the plugin.